**We shipped user profile IDs an hour ago. Can I pull a few months of Claude usage data now to see what share of requests is attributed?**

Wait, and use a shorter range. Usage data typically appears within 4 hours and can take up to 24 hours, so traffic from the last hour may not show yet. A long range has two problems: it can time out, and it counts traffic from before you started sending the `uprof_` IDs that tie requests to end customers.

On the Claude API and Claude Models on Google Cloud (Anthropic managed), call the usage endpoint of the Usage and Cost Analytics API (beta) with `group_by[]=user_profile_id`, `limit=1000`, no `time_bucket_width`, and a short, recent range such as one day.